**Worked example: a government request for an API customer's data**

Suppose a company builds a product on Anthropic's API, and a government body asks Anthropic for data about that company. Several parts of Anthropic's policy on governmental requests for user information apply.

One part is specific to business customers. When the data sought concerns an API customer or an enterprise customer, Anthropic will generally ask the requester to contact that customer in the first instance. In this example, the government body would usually be pointed to the company itself. This is Anthropic's general practice, and the policy does not state it as something that happens in every case.

Legal validity is another part. Each request Anthropic receives is evaluated to ensure it is legally valid, and this one is no different. Anthropic releases information about customers or end users only in accordance with valid legal process. It departs from that rule when it believes an emergency may result in imminent physical harm or death and that handing over the information without delay may avert it.

The last part concerns whether the company hears about the request. Anthropic provides notice to users whose data is requested. Notice is withheld if Anthropic believes it is legally prohibited from giving it, or if another rare exception applies, including a child being at risk of harm or a case of emergency. With none of those present, the company in this example would be notified that its data was requested.